The team behind a contract-summarizing tool tracks a single number, total tokens per day. It keeps rising, and nobody can say whether long documents, cache writes or wordy summaries are responsible.

The Usage and Cost Analytics API on Claude Platform breaks that total apart. Every row from `GET /v1/organizations/analytics/usage` splits tokens into these fields:

- `uncached_input_tokens`
- `cache_read_input_tokens`
- `cache_creation.ephemeral_5m_input_tokens`
- `cache_creation.ephemeral_1h_input_tokens`
- `output_tokens`

The first counts input that bypassed the prompt cache, the second counts input read from it, the two `cache_creation` fields count cache writes, and the last counts what the model generated. These are exactly the quantities that cost levers act on. The team can see whether its tokens sit in uncached input, where prompt caching and input trimming apply, or in output.